**How to turn Claude Cowork off for a Team or Enterprise organization**

Claude Cowork starts out enabled on Team and Enterprise plans, so an organization that doesn't want it has to disable it manually. Organizations that have enabled HIPAA are the exception: Cowork is off by default for them, and it stays off until an Owner turns it on in Organization settings > Cowork.

To disable Cowork for everyone:

1. Log in to the Team or Enterprise organization as an Owner or Primary Owner.
2. Open Organization settings > Cowork, at claude.ai/admin-settings/cowork.
3. Under **Cowork**, find the toggle labeled **Enable for your organization**.
4. Switch it off. Cowork is now disabled for all users in the organization.

Before you flip it, confirm that this toggle matches your goal. It decides whether Cowork is available at all, and it applies to the whole organization.

If you want Cowork for some teams and not others, Enterprise plans let you use groups and custom roles to enable it for specific teams.

If you only want to stop sessions from running on Anthropic's infrastructure, leave **Enable for your organization** alone. Cloud sessions have their own organization-wide toggle on the same settings page, "Run Cowork in the cloud." A Team plan has it on by default, and an owner can turn it off whenever they choose. An Enterprise plan has it off by default.